**Connecting Claude Desktop on 3P to a Claude Platform on AWS workspace**

*We're on Claude Platform on AWS. Which settings tell Claude Desktop about our workspace, and where do I dig up the ID?*

Two string keys in the managed configuration of Claude Desktop on 3P describe the workspace, and both are available since version 19.9903.0.

`inferenceAnthropicAwsRegion` ("Workspace region") is the AWS region that the workspace belongs to. `inferenceAnthropicAwsWorkspaceId` ("Workspace ID") identifies the workspace that usage is billed to. To find the ID, open the AWS Console and go to Claude Platform on AWS > Workspaces.

The workspace ID key is consent-required, so by default a value that a bootstrap server delivers applies only after the user approves it. An MDM profile, the local configuration file or the Enterprise Admin Console can set it without approval.